**`plan` vs `auto` permission mode in the Agent SDK: what's the difference?**

They serve different purposes in the Claude Agent SDK. `plan` is the planning mode, where Claude explores and works out a plan. Some of its calls reach your `canUseTool` callback, the function your app supplies to decide on calls that need approval.

`auto` is about who makes approval decisions. A model classifier reviews actions, with shell commands and network requests as examples, and it either allows or blocks each action it reviews. Auto mode is subject to availability.

Choose `plan` when you want to review a plan first, and `auto` when you want the classifier to judge actions. Set either through `permission_mode` in Python or `permissionMode` in TypeScript.